**New admin here. I need to tell everyone at the company something inside Claude Desktop, and they should be able to dismiss it once they've read it. Is there a feature for that?**

There is. Claude Desktop on 3P (third-party mode) has a managed-configuration key called `organizationAnnouncement`, shown in the app as "Organization announcement". It is an object key, available since version 5.1231.0, and it is off unless you set it.

Once set, it shows everyone one message from your organization, and each person can close it. The message carries a signature: "From" followed by your `deploymentDisplayName`, the key that holds the name users see for your organization. Otherwise it reads "From your organization".